A knitting-pattern assistant tidies Claude's replies before writing them to its database. Neighbouring text pieces are joined into one, long ones are cut in two for display, tool calls are moved to the end, and unfamiliar block types are discarded.

Each of those four steps is a problem on Claude API models with preserved thinking, such as Claude Opus 5.5. Dropping unknown block types, reordering, merging, or splitting blocks in an assistant turn alters the content that precedes every later block. Changed earlier content can invalidate the thinking after it; the request then fails the prefix check and can receive a 400 error.

The fix is to store the response's full `content` array untouched, in its original order, and send that back. Display formatting belongs in a separate copy. One exception exists: a turn containing a `fallback` block follows a rule of its own.